A consultancy's audit tool prints one origin per Claude setting in each client-project Slack channel. It works for the model and environment, then breaks on the standing guidance, where an array arrives.

That shape is intended in the Claude Tag API, a beta for Claude Enterprise organizations only. The `instructions` setting joins text from every level, broadest first, so several levels can contribute at once. Its entry in `sources` is therefore a list of each level that supplies text, also ordered broadest first. When no level supplies any, the list is empty.

What the list can name depends on the read. With stored values (`include_inherited` left at `false`), it can include only the channel or workspace being read. To see all contributors, the tool sets `include_inherited` to `true` and loops over the list.